Four tasks make up entry-level governance for AI agents in Anthropic's scheme. The organization states which AI uses are acceptable and which activities are prohibited, sets incident response procedures that cover the compromise of an agent, records who approves agent deployments, and deals with Shadow AI (employees using LLMs without approval from IT). Anthropic's guide "Zero Trust for AI agents" names this capability documented acceptable use and incident response policies and lists it at the Foundation tier.